**Q: My app is built on Claude. Since Anthropic signed the EU's AI transparency code and Claude already watermarks its text, I assume we have nothing more to look into?**

That assumption isn't safe. Anthropic signed the EU AI Act's Article 50(2) Code of Practice on Transparency of AI-Generated Content as a provider of generative AI models and systems, and supported Claude models mark output with embedded text watermarks and, where supported, Content Credentials (C2PA) metadata on files. If you deploy Claude in your own product, you should still independently assess what Article 50 of the EU AI Act requires of your products and services. Anthropic's stated goal is to support builders in meeting their own transparency obligations, while the assessment is yours to carry out.